**Interview question with a model answer: "What does thinking change about how Claude responds?"**

*The question.* A candidate for an applied AI role is asked to explain thinking on Claude Platform, using Claude Opus 5.6 (`claude-opus-5-6`) as the example, and to say what it cannot do.

*A strong answer.* "Start with how the text gets written. Claude Opus 5.6 emits one token after another, where a token is a word or a piece of a word. With no thinking, the opening tokens already belong to the answer, so there is no point at which an idea can be tried or an error caught beforehand.

"Thinking adds that missing stage, much as scratch paper does for a person. Claude puts the problem in its own words, tries approaches, checks what they produce, and abandons the ones that fail. The answer is then written from what survived. In the response, this work stays separate from the answer and arrives ahead of it in thinking blocks.

"The benefit is largest where a task has several steps: debugging, analysis and agent work. The amount varies too. Under adaptive thinking, Claude determines how much a request needs, so a one-fact question gets little thinking or none and a tricky bug gets a long stretch of it.

"The limit is knowledge. Thinking adds no facts. Claude still draws on my prompt, on tool results and on its training, so if it has never been given our warehouse codes, longer reasoning won't supply them."

*What interviewers listen for.* The candidate links the benefit to token-by-token generation, says that Claude sets the amount of thinking, and separates reasoning from knowledge.